A token figure in a cache diagnostics result that disagrees with `usage.input_tokens`, or is occasionally even larger, is expected on the Claude API. That figure is derived from byte lengths ahead of tokenization, so it serves to judge the scale of a prompt cache miss and should not be used for billing. It approximates the input that fell after the divergence point. All four `*_changed` reason types carry it, as in `{"type": "system_changed", "cache_missed_input_tokens": 41850}`, where the field is `cache_missed_input_tokens`.